A recipe-research app lets Claude run several server-side tool calls before answering. Its developer, Amara, wants a gauge of how full the conversation is, and she also wants to see how tokens pile up as the tool loop runs. Estimating from character counts has not worked.

In a beta Messages API response (`POST /v1/messages`), `usage.iterations` lists token usage per sampling iteration. Entries with `type` set to `message` are model sampling iterations, such as the turns of a server-side tool use loop. Reading them in order shows token accumulation across the loop, and the last `message` entry is the one from which to calculate the context window size.

In Python, on the parsed JSON:

```python
entries = response["usage"].get("iterations") or []
messages = [e for e in entries if e["type"] == "message"]
last = messages[-1] if messages else None
```

Filtering by type matters, because a `compaction` entry must never be used for context size.